**Kill the blocker or wait for it?**

A coffee roaster's wholesale-order agent is mid-upgrade, and the migration log of self-hosted Claude Managed Agents keeps printing `the database ended a migration's wait for {lock}`. A teammate suggests ending whatever is in the way so that everyone can go home.

That line, like `a migration still waits for {lock}`, means when repeated that another transaction is blocking the migration, the schema change that precedes server startup. The better choice is to let the other transaction finish, because ending it throws away its uncommitted work.

If waiting isn't possible, end it with the `pid` from the log line:

```sql
SELECT pg_terminate_backend(<pid>);
```

Either way, leave Helm alone until the migration's Job has finished or failed. Then run `helm upgrade` again.